A newsroom's lead agent hands work to helper agents, and Aisha, who maintains it, wants to see exactly which revision of each helper it will use. In Claude Managed Agents (beta, `anthropic-beta: managed-agents-2026-04-01`), an agent returned by `POST /v1/agents` whose `multiagent` field has `type: "coordinator"` lists this in its `agents` roster.

The roster has two kinds of entry. An agent reference (`type: "agent"`) names an agent that the coordinator may spawn as a session thread, resolved to a specific integer `version`. An advisor entry (`type: "advisor"`) names a model that the session's primary thread may consult mid-turn.

```json
{
  "type": "coordinator",
  "agents": [
    {"type": "agent", "id": "<agent id>", "version": 3},
    {"type": "advisor", "model": "<advisor model id>"}
  ]
}
```

Advisor entries have `model` in place of `id` and `version`, so Aisha checks `type` first.